Halfway through a long refactoring session, Diego notices that one of his guardrails for Claude is too broad and is catching edits that are fine. He wants to adjust it now, but he worries that he would have to shut Claude down and start it again before the fix counts.

With Hookify, he does not. Hookify is a Claude marketplace plugin whose rules are markdown files that warn about or block unwanted behaviors, and changes to those rules take effect immediately, without restarting Claude. Diego can narrow the pattern in the rule's markdown file, or turn the rule off through `/hookify:configure`, the plugin's interactive command for enabling and disabling rules. Either way the change applies at once, and he continues the refactoring with no restart in between.